**One coworker says admin.claude.com, another says claude.ai. Which site removes a retired Admin API key?**

*Our integrations are already on the new keys, so I just want the leftovers gone from our Claude Enterprise organization.*

Both coworkers are right, and you can use either place:

- **claude.ai:** open the API settings page at https://claude.ai/admin-settings/api-access and use its **Keys** section. In the navigation, this page is labeled **API** under **Organization settings**.
- **admin.claude.com:** open the API keys page at https://admin.claude.com/api-keys.

You've done the steps in the right order, since deletion comes after the replacement keys exist and the integrations use them. Do finish the cleanup: a key created in claude.ai never expires, and anyone with a copy of its secret can still use it.